**My MCP extension SEP just got approved! What am I supposed to do next?**

Open a pull request. SEP-2133, the Model Context Protocol extensions proposal created 2025-01-21 (status Final), says the author SHOULD produce a PR that adds the extension to its extension repository and references it in the main specification. An extension repository is a repository in the official `modelcontextprotocol` GitHub organization whose name begins with `ext-`, such as `ext-auth`.

After approval, additional clients, servers and SDKs MAY implement the extension. That step is optional for them, and SDK maintainers in particular have no obligation to add it. SEP-2133 captures the design as accepted, and the current MCP specification reflects any later changes.